What can an admin take back after setup, and what stays? Swapping the bucket is possible, and so is ceasing to use it, at the price of the workspace dropping out of the feature. Giving up the organization's access requires a request to the Anthropic account team. A customer-managed key, once attached, stays attached for good. These differences are why planning comes before any configuration of Enterprise Frontier Safeguards, the beta feature on Claude Platform on AWS.